**Availability of auto mode for custom tools**

Auto mode for custom tools, the `auto` permission policy under which the server checks each call to a tool that the developer's app runs, is in beta for Claude Managed Agents. Anthropic's changelog entry of December 9, 2026 lists three places where it is offered: the Claude API, Claude Platform on AWS, and Claude Models on Google Cloud (Anthropic managed).